Should the launch wait until every open chat has ended? An engineer at a company that sells Claude API access to interior-design apps asks this before switching on customer labels, since some design conversations stay open for weeks.

The labels are `passthrough` user profile IDs, used on the Claude API for companies that buy API access from you. Sending one for the first time changes an open conversation from no ID to a `passthrough` ID, so three effects are expected there:

- The API can drop earlier thinking blocks, the model's prior reasoning, and the reply comes without it.
- Token counts can leave out those blocks.
- A request to continue a message thread returns `404`, and the SDK thread helper replays the conversation in a new thread.

The engineer should send the ID anyway, in the `anthropic-user-profile-id` header, and keep it the same on every later request, including token counting.